**Attached the wrong key by mistake. How do I overwrite it?**

*I grabbed our staging key instead of the production one when setting up a Claude workspace. I expected that attaching the right key would overwrite the first, but it errors out.*

Overwriting isn't possible. Once a workspace has a customer-managed encryption key (CMEK), that key can't be replaced, and trying to attach another one returns:

```text
This workspace already has a different external key attached.
```

To use the production key, create a new workspace and attach the key there. Keep in mind that a key needs a workspace that retains data: the **Encryption key** setting appears only on such a workspace, so select **Standard data retention** for the new one first.